A support technician at an online-course company leaves a broken video page open, connects the team's diagnostic agent to that tab, and asks why the player failed five minutes ago. The agent gets back no trace of the error that she saw herself.

Timing explains it. In Claude's browser use tool (`browser_toolset_20260801`), the member tools `read_console` and `read_network` return console entries and network entries, and both depend on the browser automation that the application runs. They report only from the moment that automation attached to the tab, so a failure that happened earlier is out of reach. The practical fix is to attach first and then reproduce the problem, for example by loading the video page again. A second limit remains after that: the two members show only what the automation can capture, so anything it doesn't record never reaches Claude.